**Our admin put `CLAUDE_CODE_EXPERIMENTAL_CODE_MODE` set to `1` in managed settings, and I export `1` in my shell too. Code Mode in Claude Code is still off. What am I missing?**

Managed settings can't turn Code Mode on, and while they contain a `1`, Claude Code ignores a `1` in your shell. Set your own `1` in user settings (`~/.claude/settings.json`):

```json
{
  "env": {
    "CLAUDE_CODE_EXPERIMENTAL_CODE_MODE": "1"
  }
}
```

In general, the variable turns Code Mode on from the shell, user settings, or a `--settings` file, and not from managed, project, or local settings. Turning it off works differently: a `0` in the shell, user settings, a `--settings` file, or managed settings keeps Code Mode off whatever you set elsewhere.